**Plan review: testing four latency changes on a Claude API workload**

A developer proposed this plan for a measured latency search, a comparison of speed changes on the project's eval. The model, effort and thinking sweep was already finished.

> Test A against the current setup and keep it if it's faster. Test B on top of A, then C on top of both. D was sized from the logs, so ship it as is. Finally, switch everything on, including a message thread, and run the eval.

**Stacking during single tests.** B and C should each be measured once against the baseline, the current setup, just as A was. Testing on top of earlier keeps lets the sequence determine which changes look useful.

**Shipping D from the logs.** Sizing D from logs was a sound choice, since each change should use the cheapest route able to see it. Logs show seconds only, though, and so does timing one request. D must still face the eval once. Changes sized from logs aren't crossed in the combinations, so D meets the eval in the passes that remove each kept change once, which also add any change that hasn't yet met it.

**One everything-on run.** The search needs several combinations. Suppose A is kept at no cost, B is kept but costs money (a trade), and C is "can't tell" with a favorable point estimate. The list is then: all changes off; A; A plus B; A plus C.

**The message thread.** A thread stops re-sending the conversation and excludes some other changes. If it can't run with one of these, the two belong in alternative combinations and never in the same one.